Safety Cases are one of two things that the bucket must be able to receive when a company connects it to offer Enterprise Frontier Safeguards (EFS) to customers on Claude Platform. The other is Transcripts, meaning readable copies of prompts and responses. A company that lacks a bucket able to take both gets no Safety Cases for requests that carry a user profile ID.